Searching products, comparing them, planning a purchase, filling a cart and staging checkout are the shopper tasks covered by the ACME storefront, which also retains memory after a restart. On the merchant side, a morning digest, staged restocks, staged listing fixes and staged promotions belong to the portal, where a preview card is used to apply them. Both come from the retail example in Anthropic's anthropics/commerce-agents repository.